**Q: We're moving from the Claude API to either Claude Platform on AWS or the Anthropic-managed Google Cloud offering. We use direct calls and Managed Agents. Do we lose thinking anywhere?**

You keep it in both products. Thinking, which lets Claude reason through a problem before answering, has identical coverage on three platforms: the Claude API, Claude Platform on AWS, and Claude Models on Google Cloud (Anthropic managed). On each one, it is available for all models through the Messages API and through Managed Agents.

The two APIs handle it differently. The Messages API has thinking on by default and takes a `thinking` field, with defaults and accepted values that depend on the model. Managed Agents always has thinking on and offers no such field.

Watch the Google Cloud naming: on the separate Google managed offering, only the Messages API is listed for thinking.